**Passkey lock and approval for each sign-in**

A user who stores a site password for Claude's cloud browser and leaves the settings unchanged keeps a say in each use of it: Claude's sign-in with that login needs the user's approval every time. The stored password is also locked with that person's passkey. This is the default behavior that Anthropic announced on Dec 18, 2026 for its beta feature named saved logins for Claude's browser tasks.